**My textbook's cycle diagrams don't help me, and some passages have no figure at all. Can Claude help?**

Yes, through inline visuals drawn inside Claude's chat answer. A concept with moving parts, such as a cycle, a cascade or an ordered sequence, gets only one frame in a static diagram. Ask Claude to show the mechanism step by step and it can build an interactive version: "Walk me through one pass of this process. I want to see what happens at each stage." When a passage describes a structure, sequence or shape you can't picture, paste the text and Claude draws what the words refer to. Both work on claude.ai web and the desktop apps (beta, all plans, not yet mobile).